# Meeting notes: two remote admins plan for an IP allowlist lockout

**Context.** Dana and Tomás are the only admins of a Claude Platform organization, and both work from home. They are enabling IP allowlisting, a beta feature that admits covered requests only from listed IP ranges and blocks admins as well.

**1. Does the check on save protect them?** Tomás noted that the settings page tests the current address against the list when someone saves. Dana answered that it covers only that person's address at that moment. It doesn't look at servers or at the other admin, and home addresses can often change without notice, so both could be blocked on the same morning.

**2. The checkbox.** Anthropic recommends selecting **Allow admins to access this settings page from any IP address**, which lets an admin repair the list from anywhere. Tomás raised the cost: an attacker who compromised an admin session could edit the allowlist remotely. The organization has already set up the Compliance API, and its Activity Feed records allowlist changes, so edits can be audited.

**3. Recovery with the box selected.** The blocked admin opens the Claude Console, clicks **Open IP allowlist** (or goes to the Security page), and chooses **Add it** to list the current address. Turning the allowlist off is the alternative. Either way, the admin clicks **Save**, confirms, and allows up to 15 minutes for access to return.

**4. Recovery without it.** If no admin or owner could reach the page from a listed network, the remaining option would be asking Anthropic support (support.claude.com) to turn the allowlist off.

**Decision.** Select the checkbox, and have Dana review the Activity Feed for allowlist changes.